Claude Opus 4.6 has a base price of $5 per million input tokens and $25 per million output tokens, written as $5 / MTok and $25 / MTok. Requests sent through the Batch API are discounted by 50%. That discount covers input tokens and output tokens alike, so a batched Claude Opus 4.6 request costs half the base rate on each side.